It is late on a Friday, and a paralegal has three things left: record an hour of document review, fix a description on yesterday's entry, and send her finished entries on for billing. Her firm keeps time in PointOne, a timekeeping and billing-compliance platform for law firms, and she has the PointOne connector added to Claude.

Through that connector, users can create, update, and archive their own time entries, start and stop timers, and submit eligible entries for billing after confirmation. She asks Claude to create the new entry and update the old one, both of which are hers. Two conditions apply to the last task: only eligible entries can be submitted for billing, and submission happens after confirmation. Her permissions, the firm's settings, ownership restrictions, and ethical walls govern each of these actions.